A project proposal at a ferry booking company has one empty cell, labeled "per-request fees." The developer plans a job that pulls Claude Code usage numbers every day and pages through hundreds of records, and approval is stuck until that cell has a figure.

The figure is zero. The Claude Code Analytics API, the Admin API endpoint that returns daily aggregated Claude Code metrics, is free to call, for first pages and follow-up pages alike:

```
https://api.anthropic.com/v1/organizations/usage_report/claude_code?starting_at=2025-09-08&limit=1000
```

The `estimated_cost.amount` field in each record's `model_breakdown` is not a fee for the request. It is the estimated cost, in US cents, of the Claude Code usage being reported. The job still needs credentials, such as a Console Admin API key or an access token with the `org:admin` scope. Keys scoped to a single workspace don't work.